A field engineer named Callum received a Claude Code binary on a USB stick and wants to know that it is intact and genuine. He has already verified the GPG signature on the release's `manifest.json`, the checksum list that is signed for releases from `2.1.89` onward.

What remains is to compute the binary's SHA256 checksum and compare it with the value under `platforms.<platform>.checksum` in `manifest.json`. The commands assume the binary is in the current directory.

Linux:

```bash
sha256sum claude
```

macOS:

```bash
shasum -a 256 claude
```

Windows PowerShell:

```powershell
(Get-FileHash claude.exe -Algorithm SHA256).Hash.ToLower()
```

Callum can check an installed native binary the same way. In that case he runs the command against `~/.local/share/claude/versions/VERSION`, replacing VERSION with the release whose manifest he downloaded.